# Choosing settings for the next-steps plugin

Two options control the next-steps plugin (anthropics/claude-plugins-community), which offers suggested prompts above the input box after each turn.

| Option | Default | What it does |
| --- | --- | --- |
| `minAnswerChars` | `80` | Skip suggestions after answers shorter than this |
| `suggestSkills` | `true` | Tell the suggester which skills and slash commands the session has |

**How long must an answer be to earn suggestions?** `minAnswerChars` sets that threshold. An answer shorter than the value gets no suggestions. Raising it above `80` means more answers are skipped, and lowering it means fewer are.

**What does a round of suggestions cost?** To get its candidates, the plugin forks the session with `$.model.fork` when the `turn.complete` hook runs and asks the fork what the user is likely to want next. The cost is about one short reply, because the fork shares the prompt cache of the session it came from.

**Should the suggester know the session's skills and commands?** Leave `suggestSkills` at `true` if so. The plugin reads the session's skills and slash commands through `$.command.list` and places them in the question that it puts to the fork. Plugin, user and MCP commands are included along with their descriptions. With this information a suggestion can have the form `/skill arguments`, such as `/code-review high`.

**Can a suggestion point to a command that is missing?** It will not be shown. When a suggestion names a command that the session does not have, next-steps drops it.